`brand-review`, a skill in Anthropic's Marketing plugin, defines each of its legal and compliance flags. Three of them concern claims. Unsubstantiated claims are superlatives such as "best", "fastest" or "only" used without evidence or qualification. Missing disclaimers refers to financial claims, health claims or guarantees that may need legal disclaimers. Comparative claims are comparisons to competitors that could be challenged. The skill has Claude check these whether or not brand guidelines are configured.